**Security implications of SEP-1613**

SEP-1613 is the Model Context Protocol (MCP) proposal, created 2025-10-06 and Final in status, that set JSON Schema 2020-12 as the default dialect for embedded schemas. It identified no specific security implications from that choice. The proposal did describe a minor security improvement: stating a default reduces the ambiguity that could cause validation mismatches between implementations, and the result is increased predictability.